Reviewing a pull request for a brewery's batch-notes assistant, an engineer sees model names copied from a slide with capitals and dots, plus one padded with a trailing zero. She wants a quick way to spot the wrong ones by eye.

Aliases, the recommended identifiers for current Claude models, are lowercase and shaped `claude-<family>-<version>`. The dot in the version becomes a hyphen. A whole-number version has no second digit, so Claude Fable 5, Mythos 5, Opus 5 and Sonnet 5 end in a bare `-5`.

| Friendly name | Alias |
|---|---|
| Claude Sonnet 5.5 | `claude-sonnet-5-5` |
| Claude Opus 4.8 | `claude-opus-4-8` |
| Claude Opus 5 | `claude-opus-5` |
| Claude Sonnet 5 | `claude-sonnet-5` |

The shape helps her catch typos, but matching it does not prove that a model exists. Only exact listed IDs should be used, because guessed or constructed ones cause Claude API errors.